**Ending a Claude Tag Bundle's attachment to Slack**

To take a Claude Tag Bundle off a Slack channel or workspace, send a `DELETE` request for the attachment, known as a Bundle Target and identified by `target_id`. Sending the same detach again results in a 404 status. The endpoint in the beta Claude Tag organization API is Detach Bundle.

```http
DELETE /v1/organizations/claude_tag/bundles/{bundle_id}/targets/{target_id}
```